Somewhere between 35 and 50 internal AI applications had grown out of a single company's Claude-powered platform, by the count in Anthropic's guide "Building Effective AI Agents." The guide credited that growth with changing the way the company serves its millions of users around the world. The platform belonged to Coinbase, a cryptocurrency exchange that the guide also cited for its Claude-based customer support agents.